**A cloud environment with Python packages and restricted networking**

Suppose a cloud environment needs pandas and numpy installed while its container reaches only `api.example.com` and public package registries. On the Claude API's beta `POST /v1/environments` endpoint, the body sets `config.type` to `"cloud"`, chooses `"limited"` networking with that host listed, and names the libraries under `packages.pip`:

```json
{
  "name": "python-data-analysis",
  "config": {
    "type": "cloud",
    "networking": {
      "type": "limited",
      "allow_package_managers": true,
      "allowed_hosts": ["api.example.com"]
    },
    "packages": {"pip": ["pandas", "numpy"]}
  },
  "description": "Python environment with data-analysis packages."
}
```

Listing packages under limited networking carries one requirement: `networking.allow_package_managers` has to be `true`.